**The path `/data_requests/requests/{requestId}`**

`/data_requests/requests/{requestId}` is a Zoom Accounts API path with two operations that serve different kinds of data request. With `DELETE`, it cancels a data deletion request, under the operation ID `CancelDataRequest`. With `GET`, it lists the downloadable files for an export data request, under the operation ID `GetDownloadableFilesforDataRequest`.

```http
DELETE /data_requests/requests/{requestId}
GET /data_requests/requests/{requestId}
```

Both appear in the Data Requests table of the Accounts reference file in the Zoom plugin's rest-api skill, part of Anthropic's knowledge-work-plugins repository.